The team behind a tool that tags short customer reviews turned on prompt caching in their Claude API calls. The bill fell noticeably, yet their timing charts look the same as before, and they suspect a bug.

The result is consistent with how caching works. A cache read skips reprocessing the cached part of the prompt, so the time saved grows with how much of the prompt is cached. On a long prompt the saving can be large. On a short prompt it can be too small to measure, even where the cost saving is large.

The team should first confirm cache reads from the usage data. If reads are occurring and the measured seconds still don't move, prompt caching is not a latency lever for this workload. Whether to keep it is then a cost decision, and faster responses have to come from some other change.